Biosafety levels already govern lab work, and Anthropic uses them as a comparison for one of its own policies. In the Enterprise AI Transformation Guide for Life Sciences, it says its framework for assessing and mitigating catastrophic risks, as the capabilities of models advance, has a similar structure. The framework is voluntary, and it is called the Responsible Scaling Policy.